A children's audiobook producer feeds Claude's bedtime stories straight to its narrators. One script reached the recording booth without an ending, because the Rust importer accepted every result marked as a success.

In the Message Batches API, a succeeded request holds a message, and that message has a `stop_reason` saying why it stopped. With the Anthropic Rust SDK, a nested match checks both levels:

```rust
match line.result {
    MessageBatchResult::Succeeded(result) => match &result.message.stop_reason {
        Some(StopReason::EndTurn) => println!("[{id}] {}", result.message.text()),
        other => eprintln!("[{id}] Stopped: {other:?}"),
    },
    other => eprintln!("[{id}] {}", other.kind()),
}
```

Here `line` is one result line and `id` is its `custom_id`. Only `Some(StopReason::EndTurn)` leads to reading `result.message.text()`. The inner `other` arm catches messages that stopped for another reason, such as being refused or cut off. The producer sends those ids to an editor instead of a narrator.